**Q: My agent on the Claude API is nowhere near its token limit, but it seems to be forgetting things from earlier in the run. I thought everything inside the window was equally available?**

That assumption doesn't hold, and the effect has a name: context rot. Studies using needle-in-a-haystack style benchmarks found that as the number of tokens in a context window grows, a language model's ability to accurately recall information from that window goes down. The hard limit is therefore only one of two problems. A long-running agent may already be getting less out of each token well before it reaches the limit. Anthropic's API offers three first-party tools that make the window more efficient: server-side compaction, context editing (which includes tool-result clearing), and the memory tool.